**What an HTTP probe can tell you about a self-hosted runner**

A Claude Code self-hosted runner whose polls are failing still answers its health check with `200 OK`, because the status code reflects only that the process is alive. In self-hosted environments, which Team and Enterprise plans have in public beta, the runner is the process that executes cloud sessions on your hosts. A probe on the status code catches a dead runner and nothing else. The endpoint is `GET /healthz` on the configured health port, served after registration and startup checks are complete.